**I'm new to Zoom's SDK and want my Mac app to have its own meeting interface eventually. My plan is to get the stock interface working reliably before I customize anything. Is that the order the Zoom plugin for Claude suggests?**

Yes, that matches its advice. The Meeting SDK macOS Guide in the partner-built Zoom plugin, in Anthropic's knowledge-work-plugins repository, opens its practical guidance with "Get stable default UI flow first." The default UI is the stock interface you describe, as opposed to a custom UI. The second step reads "Add custom UI and advanced controls incrementally." For your app, that means a dependable default UI flow comes first, and your own interface and the advanced controls are then added a piece at a time.